**Shouldn't I simply default to the most expensive Claude model to be safe?**

Price alone is a poor way to decide. Selecting a Claude model means establishing criteria for your use case and then picking the model that fits them. The Choosing a model guide at platform.claude.com/docs/en/about-claude/models/choosing-a-model walks through that process.

The lineup shows why criteria matter. Claude Fable 5.2 ($8 input, $40 output per million tokens) targets demanding reasoning and long-horizon agentic work, while Claude Haiku 5.5 targets high-volume, latency-sensitive tasks such as classification, extraction and routing. When unsure, begin with Claude Opus 5.6, and move to Claude Fable 5.2 if your evals at higher effort still fall short. Organizations using zero data retention should check the data retention requirements before choosing either of those two.